**Binding `confirm:yes` to `y` and `confirm:no` to `n` in Claude Code**

`confirm:yes` confirms an action and `confirm:no` declines it in Claude Code's `Confirmation` context, which covers permission and confirmation dialogs. This `keybindings.json` maps them to `y` and `n`:

```json
{
  "bindings": [
    {
      "context": "Confirmation",
      "bindings": {
        "y": "confirm:yes",
        "n": "confirm:no"
      }
    }
  ]
}
```

Both keys keep typing as ordinary letters while a text field has focus. Be aware that they also act on dialogs that never show them as keys.